**Previewing a plugin cleanup in Claude Code**

Before removing unneeded auto-installed plugin dependencies, you can check which ones would go. A preview prints their names and closes with the line `(dry run — nothing removed)`, so your installed plugins stay as they were. Output that starts with `Nothing to prune` means there are no such dependencies to remove. To get this preview from your shell, add `--dry-run` to the prune command: `claude plugin prune --dry-run`.